A recent bootcamp graduate stares at an empty project folder, unsure where to begin, while his teammate slogs through the same edit in dozens of files and nobody wants to write tests. Anthropic's case study on JetBrains describes how Junie, the coding agent integrated into JetBrains IDEs, applies to each problem. On new projects, Junie can help minimize "blank page syndrome" by generating initial scaffolding, the starting code of a project, so that developers start working faster. For routine tasks, it automates repetitive work across multiple files while developers focus on more creative aspects of development. For testing, Junie automatically writes, runs, and corrects tests. The graduate could delegate the scaffolding, his teammate the multi-file edit, and either of them the tests.